**Submitting in the evening, reading the next day**

Work sent to Claude's Message Batches API can run for up to 24 hours, so the moment of submission and the moment of reading may be far apart. A Rust program bridging that gap has to keep one value, since both `batches.retrieve` (status) and `batches.results` (outputs) in the Anthropic Rust SDK ask for it. That value is on the batch returned at creation, in the field `batch.id`.

```rust
let batch = batches.create(requests).await?;
println!("Created {}", batch.id);
```